**What the Bitdefender connector includes**

Bitdefender's connector for Claude includes five items, as named on its Claude marketplace listing: a Link Checker, a Phone Number checker (written simply as "Phone Number"), a Password Generator, a Digital Footprint Checker and Product Recommendations. The listing presents them as the contents of a collection of free tools that it says help users avoid malware, phishing attempts and counterfeit websites.